**Q: If I hit Enter without pasting anything at the token prompt, do I end up with an empty Secret? This is a Helm install of a Claude Enterprise MCP tunnel, and I manage the Secret by hand.**

A: No Secret is created in that case. Here is the command for storing a new connect token:

```bash
(
  printf 'Connect token: '; read -rs TOKEN; echo
  [ -n "$TOKEN" ] && printf %s "$TOKEN" |
    kubectl -n mcp-tunnel create secret generic "tunnel-connect-$(date +%Y%m%d%H%M)" \
      --from-file=connect-token=/dev/stdin
)
```

`read -rs TOKEN` takes the token, and `[ -n "$TOKEN" ]` stops things if it's empty. Otherwise `kubectl` creates a new Secret in the `mcp-tunnel` namespace, named `tunnel-connect-` plus a timestamp, with the value under `connect-token`, and prints the Secret's name. Use your own install name if it isn't `mcp-tunnel`.